The "Notes" sheet is Sheet 5 of the historical financials workbook in Task 2 of Anthropic's initiating-coverage skill. It documents the 10-K filing date and fiscal year end, any one-time items or adjustments, and differences between non-GAAP and GAAP figures. It also records the segment breakdown, if revenue is split by product or geography, along with data quality notes and limitations.